**Creating the transcript table for a Postgres-backed agent**

The table that holds Postgres-stored transcripts for the Claude Agent SDK for Python's example adapter can be created by the adapter itself, and repeating that step is safe because it is a `CREATE TABLE IF NOT EXISTS`. The method is `create_schema()` on `PostgresSessionStore`, the reference `SessionStore` adapter, which is built from an `asyncpg` connection pool and supplied to `query()` in the `session_store` option. For production, size the pool at or above the expected number of concurrent sessions.

```python
import asyncpg
from claude_agent_sdk import ClaudeAgentOptions
from postgres_session_store import PostgresSessionStore

pool = await asyncpg.create_pool("postgresql://...")
store = PostgresSessionStore(pool=pool)
await store.create_schema()
options = ClaudeAgentOptions(session_store=store)  # pass to query()
```